**My agent's saved notes repeat themselves and some are out of date. What does dreaming in Claude Managed Agents do with entries like that?**

It handles both cases. Dreaming is a Claude Managed Agents feature, announced in research preview on May 6, 2026, that reviews an agent's past sessions along with its memory store and produces a reorganized version of that memory. During the reorganization, duplicate entries are merged, so repeated notes get combined. Stale entries are replaced, which deals with the notes that have gone out of date. A developer can let those changes go through automatically or review them before they're applied.